A school district's systems administrator wants a small widget showing seven days of Claude activity. He requested a three-month range with `limit=7` and received every day of the three months.

He is using the Get Activity Summaries endpoint (`GET /v1/organizations/analytics/summaries`) in the Claude API's beta organization analytics, which serves Claude Enterprise organizations and needs a `read:analytics` key. Its optional `limit` parameter accepts 1 to 1000 results per page and defaults to 100, but it does not yet shorten the day series, which is currently returned in full on a single page. To get seven entries, he narrows the dates:

```bash
curl -G https://api.anthropic.com/v1/organizations/analytics/summaries \
    -H "Authorization: Bearer $ANTHROPIC_API_KEY" \
    -d 'starting_date=2026-09-01' \
    -d 'ending_date=2026-09-08'
```

This covers September 1 through 7, because `ending_date` is exclusive.